**`onUserShareStatusChanged`**

`onUserShareStatusChanged` is the `IZoomVideoSDKDelegate` callback in the Zoom Video SDK for Windows that fires when share status changes. Its third parameter, `shareAction`, is the object used to subscribe to the share. Related callbacks are `onShareContentChanged` (content type changes), `onShareContentSizeChanged` (share size changes), `onFailedToStartShare` (a share fails to start) and `onShareCanvasSubscribeFail` (a share subscription fails).

```cpp
void onUserShareStatusChanged(IZoomVideoSDKShareHelper* helper,
                              IZoomVideoSDKUser* user,
                              IZoomVideoSDKShareAction* shareAction) override {
    // Called when share status changes - use shareAction to subscribe
}
```